**My team writes C# and reaches Claude through a cloud provider. Which NuGet package goes with which platform?**

The Anthropic C# SDK supports cloud platforms through separate NuGet packages:

| Platform | NuGet package |
| --- | --- |
| Claude Models on Google Cloud (Google managed) | `Anthropic.Vertex` |
| Claude Models on Google Cloud (Anthropic managed) | `Anthropic.GoogleCloud` |
| Amazon Bedrock | `Anthropic.Bedrock` |
| Claude Platform on AWS | `Anthropic.Aws` |
| Microsoft Foundry | `Anthropic.Foundry` |

Check the offering's full name before installing. Google Cloud has one package for the Google-managed offering and another for the Anthropic-managed one, and Amazon Bedrock and Claude Platform on AWS also use different packages. `Anthropic.Aws` is available in beta, and the client in `Anthropic.GoogleCloud` is in beta too.